An event planner named Ines had Cowork in Claude Desktop build a seating chart in a task running on her own laptop. She wanted a copy in the folder she keeps for that client, and her workaround was to open the file and paste its contents into a new spreadsheet.

Cowork offers a direct way. Claude Desktop v5.11492.0 (2026-11-12) added Download to the menu of files from Cowork tasks that run on the user's computer, so a copy can be saved wherever the user chooses.

Ines opens the menu of the seating chart file in her task, selects Download, and saves the copy in the client's folder. The addition covered files from tasks that run on her computer, and it requires v5.11492.0 or later.